A `400` error that names specific domain entries points to a clash between two layers of filtering in the Claude API. One layer is configured for the whole organization in the Claude Console, and the other is set per request on a web tool such as web search. Both are in force at once. The error appears when a domain blocked at the organization level, say `example.com`, is also present in the request's `allowed_domains` list.